A support tool for an internal audit team displays "Error loading message" whenever a turn in a Claude conversation comes back with nothing inside. Auditors keep asking why each one is blank.

The answer is in the record. In transcripts from the Claude Compliance API's local session messages endpoint (Claude Enterprise, sessions on users' machines), a message whose `provenance.type` is `content_unavailable` has an empty `content` array. Its `provenance.reason` states why:

- `not_captured`: no content is available for the turn.
- `client_aborted`: the client disconnected or canceled before the response completed.
- `cmek_key_revoked`: reserved for an unavailable customer-managed key, and not currently returned.
- `retention_elapsed`: the content aged past retention.
- `oversize`: a single message exceeded the per-message size bound, yet the message is still returned with empty content.

Map each reason to its own label, and add a generic label for unrecognized reasons.